**Who checks that the prompt and directory are trusted**

"The caller is responsible for ensuring the working directory and prompt are trusted." This rule applies to anyone who runs Claude Code in GitHub Actions through Anthropic's base-level action. The duty falls on the caller because the action enforces no trust boundaries itself. It is a thin wrapper whose role is to install Claude Code and run it with whatever inputs it is given. The rule is stated in the README of the Claude Code Base Action, anthropics/claude-code-base-action.